**Q: Does Hebbia help with rollout, or are we on our own after buying?**

Hebbia offers help through its AI Strategy team. Under the heading "Deployment," Hebbia's Claude Marketplace listing says this team helps a customer firm with two things: rolling out AI and managing the change that comes with it. The stated aim is adoption that lasts, or in the listing's words, "so people use it and it sticks."

The AI Strategy team belongs to Hebbia, the financial services AI platform powered by Claude and used by banking, investing, and advisory teams.